`sandbox_apply: Operation not permitted` appears whenever Claude tries to run a test suite in a mobile engineer's Code session in Claude Desktop on 3P. Her company's corporate launcher, the program that starts Claude Code on her Mac, confines it inside a `sandbox-exec` profile that the security team wrote.

When a launcher on macOS starts Claude Code inside the organization's own sandbox, Claude Code's built-in sandbox has to be turned off, or shell commands can fail this way. The administrator adds this to the device's Claude Code managed settings:

```json
"sandbox": { "enabled": false }
```

The change has a cost. With `sandbox.enabled` set to `false`, the organization's sandbox is the only thing confining shell commands. The setting also covers every Claude Code session on that Mac, so any session that starts without the launcher runs with no sandbox at all.